**Shaping analysis reports with an Agent Skill**

An analysis report might need a title, a one-paragraph overview, bulleted findings backed by data, and a numbered list of specific, actionable recommendations. An Agent Skill can request that layout by placing a placeholder skeleton in its `SKILL.md` instruction file:

```markdown
# [Analysis Title]

## Executive summary
[One-paragraph overview of key findings]

## Key findings
- Finding 1 with supporting data
- Finding 2 with supporting data

## Recommendations
1. Specific actionable recommendation
2. Specific actionable recommendation
```

The skeleton is introduced by "Use this template, adapting sections as needed for the specific analysis:" under a heading such as `## Report structure`. This arrangement is an output template.